When a contractor was paid only through PayPal or Stripe, the question of whether a 1099-NEC is still needed is left for the accountant to confirm. The reason given is that both platforms issue 1099-K forms of their own, and every payee paid through either one is flagged accordingly. This handling comes from the 1099 prep package, including its payment processor note, in tax-season-organizer, a skill in Anthropic's Small Business plugin.